**Can my executor send a PDF or some other attachment back as the result of a Claude browser action?**

Not as its own block type. Claude's browser use tool (`browser_toolset_20260801` on the Messages API) is a set of member tools, such as `navigate` and `read_page`, that your application runs. The `tool_result` you return for a member may contain `text`, `image`, and `browser_state` blocks, and nothing else. A `browser_state` block is where you report details like tab titles, tab URLs, and downloads.

Four members have a tighter rule. For `new_tab`, `list_tabs`, `switch_tab`, and `close_tab`, a successful result is exactly one `browser_state` block, with no accompanying text or image.